The Books Sync reference of payroll-prep, a skill in Anthropic's small-business plugin, lists the components of a standard payroll journal entry, and two of them are debits. The first is wages expense, or job cost, whose amount comes from gross wages by person, as allocated. The second is employer payroll tax expense, which covers the employer share only.